**`GetStreamingResponseAsync` in the C# MCP client**

`GetStreamingResponseAsync(query, options)` sends a user query to Claude and streams the reply. The C# example client for the Model Context Protocol (MCP) calls it on `anthropicClient`, its Microsoft.Extensions.AI chat client for `claude-haiku-5-5`. `query` is the text the user typed, and `options` is the `ChatOptions` object holding the MCP server's tools. An `await foreach` loop writes each streamed message to the console.

```csharp
await foreach (var message in anthropicClient.GetStreamingResponseAsync(query, options))
{
    Console.Write(message);
}
Console.WriteLine();
```